# The named AWS profile on an SSH host

The named profile for Claude Desktop SSH remote sessions on Amazon Bedrock is created on the host, under the name set in `inferenceBedrockProfile`. It goes in a `config` file, a `credentials` file, or both, located in `~/.aws` or in the folder that `inferenceBedrockAwsDir` names. The Claude Code engine has no other way to sign in, so the profile has to name its own source of credentials. An instance role on the host isn't enough by itself. Host-profile sign-in works with Claude Desktop 7.37095.0 or later on Linux or macOS hosts.